**What should my prompt include if I want Claude.ai to build a form for planning a process improvement?**

Ask Claude for an artifact, a fillable planning template, whose questions cover five things: what the current workflow looks like, where the pain points and bottlenecks are, what inputs and outputs are involved, what success would look like, and what constraints you work within.

Then specify the format. Request clear sections, fill-in-the-blank areas, and helpful prompts so you don't miss details. Say that completing it should produce a file you can give back to Claude with everything needed to design a practical solution, and ask for instructions at the end explaining how to use the completed template with Claude.